**`ValueError: ANTHROPIC_API_KEY not found`**

This error appears in the Python notebook "Introduction to Claude Skills" from the Claude Cookbook (October 2025) when the Anthropic API key has not been loaded. The fix has three parts. Make sure the `.env` file exists in the notebook's parent directory, check that the key is set in it, and restart the Jupyter kernel after creating or editing `.env`.

```
ANTHROPIC_API_KEY=sk-ant-api03-...
```